**Q: Zapier ranks above scheduled exports on the Claude for Manufacturing access ladder, so we should load our production history through Zapier. Correct?**

Not for history. The custom-connector skill's seven-tier ladder is normally worked in order, but it has one deliberate crossover. For bulk or historical data, Claude is told to skip Tier 5 (a Zapier or iPaaS bridge) and Tier 6 (screen-level automation, or RPA) and go straight to Tier 7, a scheduled export. The reasoning is that pulling three months of production history through Zapier is slow, expensive and pointless when a nightly CSV does it properly. Tier 5 is for events, such as "a work order was created" or "a quality hold was raised." Tier 7 is for volume.